**Q: I figured that checking on a batch or a file and downloading what's in it would be two privilege levels. Which predefined role gives metadata only?**

None of them. Claude Models on Google Cloud (Anthropic managed) puts metadata and content under the same `get` permission:

```
messageBatches.get
  GET /v1/messages/batches/{message_batch_id}
  GET /v1/messages/batches/{message_batch_id}/results

files.get
  GET /v1/files/{file_id}
  GET /v1/files/{file_id}/content
```

Whoever can read a batch's metadata can download its results, and whoever can read a file's metadata can download its content. Both permissions are in all three predefined roles: `roles/claude.admin`, `roles/claude.user`, and the read-only `roles/claude.viewer`. Granting Viewer therefore hands over batch results and file contents too.